**A change that looked like no change to the cache**

Only one of the modifications in Anthropic's October 20, 2026 cache test produced the same token counts as leaving the request untouched: 101,000 read from the prompt cache and zero written. The result held on the Messages API for Claude Haiku 5.5, Claude Sonnet 5.5, Claude Opus 5.5, and Claude Fable 5.1, across two conversations per model, using the 5-minute cache, adaptive thinking, and no tools. That modification set a new effort level on a message rather than on the whole request, which is a per-message effort change.